Sofia's trip-planning bot can already display what a weather server offers, but she has not worked out how to make the server actually do something. She also needs to tell which reply belongs to which question when several are in flight.

A Model Context Protocol (MCP) client executes a tool with the `tools/call` method. It is a standard JSON-RPC 2.0 request whose unique `id` correlates the request with its response. The `params` object holds `name` (the tool), `arguments` (its inputs) and `_meta` (the standard per-request fields):

```json
{
  "jsonrpc": "2.0",
  "id": 3,
  "method": "tools/call",
  "params": {
    "name": "weather_current",
    "arguments": {
      "location": "San Francisco",
      "units": "imperial"
    },
    "_meta": {
      "io.modelcontextprotocol/protocolVersion": "2026-07-28",
      "io.modelcontextprotocol/clientInfo": {
        "name": "example-client",
        "version": "1.0.0"
      },
      "io.modelcontextprotocol/clientCapabilities": {
        "elicitation": {}
      }
    }
  }
}
```

The server's response also carries `"id": 3`, which is how Sofia's bot pairs it with this request.